`Could not resolve host`, `Network is unreachable`, and `Operation not permitted` can show up in Claude Code for a host you have already allowed, when the sandboxed command is plain `ssh`, `dig`, or a database client. Bash sandboxing lets traffic out through its sandbox network proxy, and these programs, most database drivers among them, don't use it. They need to run outside the sandbox, where they get your own reach into files and hosts, which is a reason to write a tightly scoped pattern. That pattern goes in the `sandbox.excludedCommands` list.